Two developers of a beekeeping advisor on `claude-opus-5-6` plant the same edit in a test conversation: a `system` prompt added on the third request. One gets a normal answer and the other gets a failed request.

Their requests differ in `thinking.block_binding.prefix_mismatch_behavior`. This Claude API setting decides what happens to a thinking block that fails the prefix check, meaning that something before the block changed after Claude produced it. Both values go with the beta header `anthropic-beta: thinking-binding-controls-2026-08-01`.

```json
{
  "thinking": {
    "type": "adaptive",
    "block_binding": {
      "prefix_mismatch_behavior": "drop_block"
    }
  }
}
```

With `"drop_block"`, a response comes back, and its `input_transformations` array holds a `thinking_dropped` entry for each invalid block. With `"error"` in that place, the third request gets the 400 error containing "The block is bound to a different conversation". Dropping shows the full list of invalid blocks, while the error stops at the first, which suits failing a build.